# Questions and answers: choosing `setting_sources` in the Python Agent SDK

`setting_sources` is the `ClaudeAgentOptions` option that lists which Claude Code settings files the Python Agent SDK loads from disk.

**How do I get CLAUDE.md instructions into my agent?**
Add `"project"` to the list. CLAUDE.md project instructions are loaded through that source.

**Can I load the repository's settings and skip the rest?**
Yes. Name only the source you want. A `query()` call with `prompt="Run CI checks"` and the options below reads `.claude/settings.json` and disregards user and local settings:

```python
from claude_agent_sdk import ClaudeAgentOptions

options = ClaudeAgentOptions(setting_sources=["project"])
```

**Which file wins when several are loaded?**
For most settings, `.claude/settings.local.json` (local) ranks highest, `.claude/settings.json` (project) comes next, and `~/.claude/settings.json` (user) ranks lowest. With `["user", "project"]`, for instance, a conflicting value of that kind comes from the project file.

**What if my application should define everything itself?**
Write it as an SDK-only application: pass an empty list to opt out of filesystem sources, and supply subagents and tool permissions in code.

```python
from claude_agent_sdk import AgentDefinition, ClaudeAgentOptions

options = ClaudeAgentOptions(
    setting_sources=[],
    agents={
        "code-reviewer": AgentDefinition(
            description="Reviews code changes",
            prompt="You are a code reviewer. Report issues in the diff.",
        ),
    },
    allowed_tools=["Read", "Grep", "Glob"],
)
```

The empty list takes effect only on releases newer than Python SDK 0.1.59, and managed policy loads regardless of it.

**How do I pick between `["project"]` and `[]`?**
Choose `["project"]` when the agent should follow the repository's shared settings or its CLAUDE.md. Choose `[]` when the Python code is meant to carry the configuration and none of the three settings files should be read.